Before shipping an upgrade from Claude Fable 5.1 to Claude Fable 5.2, list every path by which a conversation can end up on a different model: a cost-based router, a retry after a refused request, a rollback to the previous version. For each path, find out whether the receiving model keeps Claude Fable 5.2's thinking blocks, the blocks holding its reasoning. Many won't, and a return to Claude Fable 5.1 discards them without an error. This is the model switch check in the Claude Fable 5.2 migration.